Samuel has inherited a colleague's engagement and wants to know when it began and what prompted it. The matter-workspace skill in the regulatory-legal plugin, from Anthropic's claude-for-legal repository, seeds a `history.md` file for every matter (one client engagement) it creates. That file is an append-only event log with the most recent entry at the top, so the opening entry sits at the bottom once others accumulate. It starts from this seed:

```markdown
# History: [Client] — [short description]

Append-only event log. Most recent at top.

---

## [YYYY-MM-DD] — Matter opened

Intake completed. Slug: `[slug]`. Status: active.
[Any initial context worth preserving beyond matter.md — e.g., "Opened in response to inbound MSA draft from [counterparty]."]
```

The dated "Matter opened" entry tells Samuel that intake was completed, gives the slug (the matter's short name) and active status, and keeps any starting context that `matter.md` does not hold.